**`/rest/api/3/issue/{keyOrId}/transitions`**

`GET /rest/api/3/issue/{keyOrId}/transitions` in the Jira Cloud REST API returns the transitions that are valid from the issue's current status, and only those. Adding `expand=transitions.fields` reveals the fields each transition requires. A `POST` to the same path performs one and responds `204` on success. The jira-api skill in Anthropic's claude-tag-plugins repository shows this body, in which `<ADF>` stands for a comment in Atlassian Document Format:

```
{"transition":{"id":"31"},"fields":{"resolution":{"name":"Done"}},"update":{"comment":[{"add":{"body":<ADF>}}]}}
```